**Q: I keep seeing "Claude on Google Cloud" mentioned. What is it, exactly?**

A: Claude on Google Cloud is the offering that lets teams run Anthropic's Claude models using Google Cloud's infrastructure, governance, and scaling. The two companies supply different parts: the models come from Anthropic, and the platform they run on comes from Google Cloud. Anthropic presents the offering as a way to build advanced AI agents and says it gives teams what they need "to go from prototype to production faster." Its partner page sums up the design as "Built for performance, safety, and scale."